**Node readiness decides how long leftover code can run**

`Ready` or not `Ready` sets the bound on code inside a `Terminating` sandbox pod of self-hosted Claude Managed Agents: as much as 6 minutes on a `Ready` node, and unlimited time on a node that isn't. You can meet such a pod after a session has ended, when a search for the session's sandbox comes back empty. The sandbox was deleted minutes after the session's end by the component that starts sandboxes on Kubernetes, the dispatcher.